Parsing a raw response on the async client takes an `await` in version 1.0 of Anthropic's Python SDK. Async code upgraded to this release should be checked for places where `parse()` is called without one, because the call now needs to be written this way:

```python
await response.parse()
```

The results affected are those obtained through `with_raw_response` on the async client of Python SDK 1.0.